Reading an email thread and replying to it, opening a codebase and deploying an update, or turning a design brief into a first draft are all tasks that take a language model beyond chat. Anthropic lists these as real-world work that models can perform once they are connected to outside systems, and it credits that ability to the Model Context Protocol (MCP), an open standard for such connections.